**Algorithmic-art skill: how long is the philosophy document, and what format?**

Anthropic's algorithmic-art skill, in the anthropics/skills repository, tells Claude to write the algorithmic philosophy as 4-6 paragraphs and to output it as a .md file. The philosophy is the written aesthetic vision that comes before any p5.js code. The skill asks for poetic computational philosophy that brings the intended vision together and avoids repeating the same points.

Two content requirements go with it. The text should leave creative implementation room for "the next Claude," which interprets the philosophy algorithmically. It should also emphasize repeatedly that the final algorithm must feel meticulously crafted, refined through countless iterations, and made by someone at the absolute top of their field in computational aesthetics.